**Two recommended starting points for building evals**

"Demystifying evals for AI agents" and the webinar "Evals for AI agents: how product builders get the most out of every new model" are the resources that the Claude Cookbook guide "Cost Optimization on the Claude API" recommends to builders who need assistance creating evals. Evals are test suites that measure whether an agent still does its task correctly. They matter for Claude API cost work because a robust suite is what protects a workload from severe quality regressions as cost levers are applied.